A library's circulation clerk, Tomás, needs a Databricks report that shows when loans are due a week out, how many days a book was kept, and when a membership renews next month. He learned SQL on Snowflake and is unsure which date goes first when measuring a gap.

The Databricks SQL reference in the `sql-queries` skill of Anthropic's data plugin lists these functions:

```sql
-- Current date/time
CURRENT_DATE(), CURRENT_TIMESTAMP()

-- Date arithmetic
DATE_ADD(date_column, 7)
DATEDIFF(end_date, start_date)
ADD_MONTHS(date_column, 1)
```

`DATE_ADD` handles the due date and `ADD_MONTHS` handles the renewal. The Databricks form of `DATEDIFF` puts the end date first and the start date second. The same skill writes the Snowflake form as `DATEDIFF(day, start_date, end_date)`, with a unit argument and the start date ahead of the end date, so Tomás has to reverse his habit.